"`low`, failures re-run at `high`" is an effort policy that solved about 97% of tasks for about $0.17 USD per task with Claude Opus 5.5 on a SWE-bench Pro subset. Starting at `medium` and re-running failures at `high` also reached about 97%, for about $0.24 USD. Everything at `high` solved 95.3% for $0.29 USD. Anthropic computed these figures task by task from its effort runs, counting the failed cheap attempts. At `low`, 13% of tasks failed.